**`.explain()` on a moderation verdict**

`explain()` is the Python method on the result of `evaluate(rules, fields, context)` in the Claude Cookbook guide "Content policy enforcement with Claude". The engine appends every assertion to a trace with its all/any/not structure, and `explain()` presents the decision, each assertion with its actual value, the rules that were out of scope, and any fields that could not be determined. For the guide's synthetic bonus rules, `demo_rules`, in California:

```python
print(evaluate(demo_rules, {"bonus_amount_usd": 1500}, {"state": "CA"}).explain())
```

```
DECISION: FLAG
  ✗ [flag] bonus_cap_flag
      T  bonus_amount_usd gt 1000  (actual: 1500)
  – out of scope: nj_bonus_cap_block
```